# Design note: persistent state for a self-maintained Access Transparency verifier

**Scope.** This note covers what a custom verifier keeps between runs against the Access Transparency transparency log (beta), which Claude Platform serves through the Compliance API next to the Activity Feed.

**Run order.** The verifier fetches keys, establishes the latest checkpoint (the log's signed commitment to its entries), checks the origin line, checks signatures, proves append-only growth, proves inclusion of events, re-checks known events, and saves. Saving is the last of the eight steps, so the stored checkpoint is one that verified. It doubles as evidence and as the next starting point.

**Stored checkpoint.** Its tree size is the input to the next run's consistency proof request, which returns the newest checkpoint along with the proof. With no stored checkpoint, on the first run, the verifier calls the checkpoint endpoint instead.

**Stored event records.** They must support three invariants:

- An event read a second time has the index and leaf bytes it had when verified.
- An event that had an index never loses it.
- During enrollment, no event newly shows up without an index.

The third invariant needs a baseline. Events that lack an index on the first run are pre-log history, so the verifier remembers that set.

**Coverage limit.** Re-checking reaches only the events a run reads again. A run limited to recent events says nothing new about older ones, and those are covered by verifying the retained copies again.

**Leaf versions.** A leaf version is a version byte with a fixed field set, such as `0x01` or `0x02`. The team must add a new version's fields, plus the rule for choosing which entries to rebuild, ahead of the log's first leaf in that version.